**Q: A developer says the safety hooks she wrote stop running when a certain app launches Claude Code. Which lock do I set to prevent that?**

If the app is passing `strictPluginOnlyCustomization`, no lock will prevent it. That key, when supplied through parent settings (the settings a host app passes as it starts Claude Code), clears the parent-settings filter whichever `allowManaged*Only` locks you have set, including all five. Its effect is that Claude Code ignores the developer's own customization, and protective hooks are part of what gets ignored. Account for this when deploying `parentSettingsBehavior: "merge"`, because the opt-in lets any host process supply parent settings, including Agent SDK applications and IDE extensions.